An organization running Claude structured outputs on Amazon Bedrock or Claude Models on Google Cloud (Google managed) will not see a 429 when it exhausts its share of compile time for JSON output schemas. Those two platforms answer with a 529 error instead. The same status is used when the API is simply occupied with compiling schemas, which calls for retrying later and is reported, before Claude runs, as a 529 `overloaded_error`. Rules differ in places for Claude 5.5 and earlier models.